Before a change window, Olu, an IT technician at a logistics firm, likes to collect every value a setup screen will ask for. His ticket says to let Claude file tasks and read project status in Asana, and he wants to know what to gather and whether he must look up a web address.

The connect form for the Claude Tag Asana connector has two fields:

| Field | Value |
| :- | :- |
| Claude's personal access token | The personal access token from Asana |
| Allowed websites | `app.asana.com` (preset) |

Olu has only one item to bring, the token, which should come from a dedicated Asana seat for Claude rather than from a service account. The allowed website is already set. He finds the form under **Organization settings > Claude Tag > Claude's connectors** by clicking **Add** and selecting **Asana**, and saves it with **Connect**.